`session.on(...)` subscribes to events emitted by a Zoom Cobrowse SDK customer session. The zoom-cobrowse-sdk skill's example listens for `pincode_updated`, `session_started`, `agent_joined`, `agent_left` and `session_ended`. The `payload.pincode` value delivered with `pincode_updated` is the PIN that the customer shares and that the agent should use to join.

```javascript
session.on("pincode_updated", (payload) => {
  console.log("PIN Code:", payload.pincode);
});
session.on("session_started", () => console.log("Session started"));
session.on("agent_joined", () => console.log("Agent joined"));
session.on("agent_left", () => console.log("Agent left"));
session.on("session_ended", () => console.log("Session ended"));
```